An organization that has registered four gateway addresses and one authorization-server audience address in Claude Tag has no slot left for a sixth of either kind. Both kinds of address share one pool, and the pool belongs to the whole organization. The cap behind this is the Federated agent access limit of 5 registered addresses per organization.